**Q: I've been lowercasing everything in incoming MCP headers, names and values alike, because I thought HTTP headers ignore case. Is that fine?**

Only the names ignore case. The conformance tests in MCP SEP-2243 (created 2026-02-04), which adds the `Mcp-Method` header to Streamable HTTP POST requests to mirror the JSON-RPC `method`, treat header names as case-insensitive and method values as case-sensitive:

```
mcp-method: tools/call    (server MUST accept)
MCP-METHOD: tools/call    (server MUST accept)
Mcp-Method: TOOLS/CALL    (server MUST reject)
```

If your server lowercases the value, it would accept the third request, which the tests require it to reject. Match the name in any case and compare the method value exactly. SEP-2243 is a Final, historical record, so confirm details against the current MCP specification.